A vendor of knowledge-base software ships a connector that copies useful Claude Code and desktop Cowork conversations into its customers' wikis. The developer wants one sync interval for every customer and has pencilled in "quarterly".

Those conversations run on users' machines, so the Compliance API returns them as local sessions at `/v1/compliance/apps/sessions/local`, for Claude Enterprise organizations only. How long a local transcript lasts varies by organization. The default is 6 years. When the organization has set a finite custom conversation retention period, that period applies. With HIPAA readiness enabled, it is 30 days.

A quarterly run would therefore lose transcripts for a customer on the 30-day period. The connector should sync more often than the shortest period it might meet. These figures cover local sessions only: remote sessions, such as Cowork in the cloud, have no default retention period.